# Five mistaken beliefs about sign-in on self-hosted Claude Managed Agents

Each belief below concerns the `auth` settings of a self-hosted Claude Managed Agents server, where every entry of `auth.issuers` describes one OpenID Connect issuer whose tokens the server accepts.

**"Refusing the server API key leaves admin tools working."** `auth.refuse_server_api_key: true` refuses the key on every route, and each admin CLI command that takes the key fails afterward. The default is `false`, and `true` requires one issuer or more.

**"I can set the issuers through an environment variable."** All `secret_store` settings have one, such as `CMA_SECRET_STORE__ADDRESS`, formed from `CMA_` and the uppercase key with `__` for each dot. `auth.issuers` and `auth.refuse_server_api_key` are file only.

**"Allowing the issuer's host through the firewall is enough."** Signing keys come from the `issuer_url` host and from the `jwks_uri` host that the discovery document names, so both need outbound access. The alternative is `jwks_file`, a path to a JSON Web Key Set file, which removes all contact with the issuer.

**"The first matching `roles` pair decides."** The server reads groups from the claim in `groups_claim` (default `groups`, and a leading `/` makes it a JSON Pointer into nested claims). It compares them with each `group`, exactly or as a pattern where `*` covers any run of characters and `?` covers one. Among `admin`, `developer`, and `user`, the highest match wins.

**"`default_role` and extra audiences are harmless conveniences."** `default_role` goes to callers who match no `roles` entry, so it fits only when everyone who can obtain a token for the audience should have access. An application's client ID in `audiences`, the permitted `aud` values, admits that application's tokens from any holder. List it only if those tokens travel nowhere else.